A contractor maintains a weekly digest that lists the feedback questionnaires admins have launched in Claude at a hotel group. Every entry prints a blank title, and entries grouped by title collapse into a single row.

The digest reads `survey_name` from the `claude_survey_created` activity, which the Claude API returns from `GET /v1/compliance/activities` when an organization admin launches an in-app survey. That field is deprecated and always empty, because the survey's name is no longer recorded. Retrying the request will not fill it.

The contractor should identify each survey by `survey_id`, a tagged ID such as "srvy_01HX...", and group the digest on that value. The same `survey_id` field appears on `claude_survey_closed`, `claude_survey_deleted` and `claude_survey_response_submitted`, so it also links a launch to the survey's later events.